A finance lecturer is preparing a valuation template for her class. Some input cells are still blank, and the ratios that depend on them show errors instead of numbers. She wants the sheet to cope with blanks and zeros.

The error she sees is #DIV/0!. The troubleshooting guide of the dcf-model skill, in Anthropic's GitHub repository anthropics/financial-services, traces it to division by zero or to empty cells in a discounted cash flow (DCF) model. Its solution is to add IF statements that handle zeros, using this pattern:

```
=IF([Divisor]=0,0,[Numerator]/[Divisor])
```

The formula tests the divisor first. If the divisor equals zero, the cell returns 0, and otherwise it divides the numerator by the divisor. The lecturer replaces `[Numerator]` and `[Divisor]` with her own cell references in each division that produces the error.